# How to Get to the Chart Package with initiating-coverage

The `initiating-coverage` skill belongs to the equity-research vertical plugin in Anthropic's GitHub repository anthropics/financial-services. It creates institutional-quality initiation reports, meaning first-time coverage of a company, through five tasks: company research, financial modeling, valuation analysis, chart generation and final report assembly. The charts come fourth, and these steps lead to them.

1. **Ask for a numbered task.** A broad request such as "Write an initiation report for [Company]" does not set any work in motion. The skill tells Claude to respond by listing the five tasks and asking which one you want first, without guessing a starting point. Its menu describes the fourth item as "Chart Generation - Create 25-35 charts".

2. **Finish Tasks 1, 2 and 3.** Chart Generation lists all three as prerequisites. Send a separate request for each, and place Task 3 after Task 2, since the valuation requires the financial model.

3. **Account for external data.** The skill names external data as a further prerequisite for Task 4, in addition to the earlier outputs.

4. **Request Task 4.** One of the skill's own example wordings is:

```
"Do Task 4 for Tesla"
```

5. **Expect a check before any charts are drawn.** Claude's instructions are to verify prerequisites before starting any task. Tasks 3-5 depend on earlier tasks, and the skill says they are never to be executed unless the required inputs have been verified to exist.

6. **Collect the deliverable.** Task 4 yields 25-35 charts as PNG or JPG images, handed over together as one .zip file.